**A season-long garden thread breaks after a wording fix**

Gardeners using a planting-advice app keep one chat with Claude Opus 5.6 open from spring to harvest. The developer wants the assistant to start giving measurements in metric units, so she edits the system prompt that the backend sends with every request. New chats work, but some old threads now come back with a 400 error.

Editing the system prompt in the middle of a conversation can fail the Claude API's prefix check, and the API then returns a 400 error. The fix treats the two groups of chats differently. Conversations that begin after the change get the revised system prompt. Conversations already underway keep the system prompt they started with, and the metric-units instruction is added to them in a new message.